It behaves like a flaky test: a transit-alerts team's deploy step sometimes works and sometimes acts as though it received no input. The step renders an agent definition from a template and hands it over live:

```sh
python3 gen.py | ant beta:agents create
ant beta:agents create < <(python3 gen.py)
```

Neither form is safe with `ant`, the Anthropic CLI for the Claude API. It checks stdin a single time and waits at most 10 ms. If nothing has arrived by then, it doesn't read stdin at all, so a generator that needs longer loses the race. The body has to be ready before `ant` starts, through a heredoc, `< file`, or captured output:

```sh
body=$(python3 gen.py) && ant beta:agents create <<<"$body"
```

One case differs: when a required field holds a secret, `printf '%s' "$body" | ant ...` replaces the here-string, which can put the body in a temp file.